**Questions developers ask before a measured latency search on the Claude API**

The search compares many latency changes for one Claude API workload on an eval. It suits a project that has an eval covering the workload, wants many changes weighed against each other, and has approved a budget or is about to.

*Can the rules be decided once the first results are in?*
No. The decision rules and the plan go into the report file before the first comparison. Each stage's results are also recorded before the next stage's are read. This ordering keeps anyone from picking a rule after seeing what it would produce. If a rule does change later, the reason is written next to it.

*Is the baseline run good for anything besides noise?*
Yes. Running the current setup alone also supplies data for pricing the plan and for the eval check, which precedes every search.

*What happens when the current setup is already below the quality bar?*
Finding a configuration (a combination of model, effort and thinking) that clears the bar becomes the first job. That configuration then takes over as the baseline.

*Should some tasks be reserved for the final re-run?*
Only when the search set and the reserved set would each still hold enough tasks for the chosen percentile. When they wouldn't, the final re-run is a fresh pass over the same tasks, and the report has to say so.

*May concurrency vary from stage to stage?*
Total concurrency stays fixed for the whole search. One case is handled differently: if concurrency, or the number of items per request, is the lever under test, the whole job is timed at the concurrency that production uses.